# Test plan: exercising a "deny `unreadable`" rule before enforcement

**System under test.** An AI security server connected to Inference hooks (Claude Enterprise only), with beta file checks. Its rule denies blocked Microsoft Purview labels and any file whose label answer is `unreadable`, meaning the file can hold a label but Anthropic couldn't read one.

**Setup**
1. Complete the **Turn on file checks (beta)** setup step, with a rule that reads `file.sensitivity_labels.type` in each file frame.
2. Under **Failure handling**, choose **Shadow mode** as the **Mode**. Prompts and tool calls also stop being blocked, because shadow mode can't cover files alone.
3. Turn on **Enforce verdicts**; nothing flows to the server without it.
4. Confirm that the page shows **Shadow mode — not blocking**.

**Cases**

| Upload | Expected answer | Logged verdict |
| --- | --- | --- |
| Word, Excel, PowerPoint or PDF file that your organization marked with a blocked label | `found` | Deny |
| Old Office file with no label | `unreadable` | Deny |
| Damaged file that could hold a label | `unreadable` | Deny |
| Encrypted newer Office file, or PDF needing a password or key, with no readable label | `unreadable` | Deny |
| Encrypted PDF that opens with no password | Normally `found` | Depends on its labels |
| Encrypted ZIP file | Normally `not_applicable` | Depends on other fields |
| Image | `not_applicable` | Depends on other fields |

**Reading the results.** The first case must use your own labeled files. The PDF and ZIP rows show that this rule isn't a ban on encryption. Labels reveal nothing about `not_applicable` files, so judge them by other fields, and by content if you send it. A refused upload during the run doesn't by itself mean shadow mode failed: with **Check files** on, a few refusals remain, such as when Anthropic can't read your organization's settings.